A website may stop a browsing task to request a PIN, the answer to a security question, or an API key. With the latest version of Claude Desktop, Claude can collect that value in the built-in browser through a prompt built to hold the typed text back from the chat. That prompt is the secure form. Its protection has limits, because a value that the site shows or retains on the page may be readable by Claude, and some sites don't offer the form at all.